To find a finished report on a team's Claude usage, an Enterprise admin looks in the Analytics sidebar of Claude. Completed reports are listed there with the label Ready; the image in Anthropic's September 10, 2026 beta announcement showed two reports in that state. The sidebar entry that leads to this list is named Smart Reports.